Having Anthropic's reviewers functionally test each tool of an MCP connector takes longer than an automated policy scan and involves more direct attention from those reviewers. In the Claude connector directory, that slower, higher-touch process is Verified review. It stands apart from the default path, where a submitted server is scanned automatically and approved as a Community connector. Anthropic may escalate a listing to it when the listing is flagged as highly useful to Claude users.